Nothing is sent, posted, or paid until the user approves it. This approval step applies when a business owner hands Claude a job like chasing invoices, planning payroll, or closing the month in their connected tools. Anthropic stated the rule in its Claude changelog entry for Claude for Small Business, its package of connectors and ready-to-run workflows.